**Briefing for Engineering Leads: Anthropic's Claims About Debugging Time**

**Subject.** Anthropic's article "Fix software bugs faster with Claude," dated October 28, 2025, compares conventional debugging with debugging assisted by Claude.

**Where Anthropic says time is lost.** Teams typically parse logs and stack traces, reproduce the issue locally, add instrumentation and redeploy, and review recent code changes. The article grants that these four methods work. It calls them slow because every step needs deep system context and correlation effort, enough to turn a 20-minute fix into a 3-hour investigation.

**Change review as an example.** Developers comb Git histories, pull request discussions and deployment logs for the commits, dependency updates and configuration changes that coincided with the problem. Thorough analysis can find the root cause. The obstacles are that dozens of changes ship to production each day across multiple services, and that complex issues cross repositories and hinge on interactions between modifications that seem unrelated.

**What Anthropic proposes for triage.** Paste cryptic error logs into Claude and ask for "probable root causes ranked by likelihood." The article, which names Claude Sonnet 4.5 as the model answering on Claude.ai, says Claude points to the responsible service, configuration change or code path. A vague assignment like "investigate API failures" becomes "check rate limiting in auth service."

**What Anthropic proposes for deeper investigation.** Claude Code, a command line tool for agentic coding, is installed and then launched in the project with two commands:

```
npm install -g @anthropic-ai/claude-code
claude
```

**The headline claim.** Anthropic states that, with Claude Code analyzing the codebase and examining its dependencies, typical debugging time drops from hours to minutes.